Rosa, a trademark lawyer, launched setup from inside a project folder, but the documents she wants help with are in Downloads. A warning appears before the orientation.

It comes from the install scope check in the legal-builder-hub cold-start interview, part of Anthropic's anthropics/claude-for-legal repository. If Claude notices that the working directory is inside a project rather than the user's home directory, it says once that the plugin may be project-scoped, which means it can read only files in that directory. To read documents from elsewhere, such as Downloads, Documents or Dropbox, the warning points to a user-scoped install, described in QUICKSTART.md.

Claude asks Rosa to confirm before proceeding. She can continue with project scope and move files into the folder, or pause to reinstall user-scoped. Had she started in her home directory, the check would have been skipped silently.